**Q: What's the complete list of places to edit when an MCP connector server needs a different name for Claude Opus 5.6?**

The list depends on whether the conversation has started.

- **New conversations:** Change the name in `mcp_servers` and in `tools`. Those two edits are enough.
- **Running conversations:** Make the same two edits, then put the new name in the `server_name` field of each `mcp_tool_use` block that you send back in the history.

The extra step for running conversations carries a warning. Rewriting `server_name` edits earlier turns, so you might need to drop the blocks that fail as a result. Choose a replacement name that Claude Opus 5.6 accepts, such as a short one like `example-mcp` made of ASCII letters, digits, hyphens and underscores.